**What counts when Claude Code compares managed sources**

Two keys steer how managed settings are read without being policy themselves: `managedSourcesBehavior` and `wslInheritsWindowsSettings`. Claude Code calls these control keys, and every other settings key is a policy key. A similar line runs through the sources. Remote settings, MDM or OS-level policy, and managed settings files sit on one side, while the HKCU registry sits on the other because a user can write to it. The three on the first side are called admin sources.